**How to set up a Zoom App's domain allowlist**

A Zoom App runs inside the Zoom client's embedded browser, and that client loads URLs only from domains that appear on the app's allowlist. These steps follow the Zoom Apps architecture guide in the Zoom plugin's zoom-apps-sdk skill (anthropics/knowledge-work-plugins repository).

**Step 1: Collect the domains.** Four kinds of domain are required on the list:

- The domain of the app itself, for example `yourdomain.com`.
- `appssdk.zoom.us`, if the app uses the CDN.
- Each CDN domain from which the app gets fonts, CSS or images.
- Each API domain that the frontend calls directly.

The second entry is conditional: it applies when the CDN is in use. The last entry is defined by direct calls from the frontend, so review the frontend's own requests when you compile it.

**Step 2: Enter them in Marketplace.** The allowlist is configured at this path: Marketplace -> Your App -> Feature -> Zoom App -> Add Allow List.

**Step 3: Open the app in the Zoom client and look at the panel.** A missing allowlist fails silently. Without it, the embedded browser displays a blank panel and reports no error at all. If an empty panel appears, go back to Add Allow List and compare its entries with the domains you collected in the first step.